Moving the model traffic of a self-hosted Claude Managed Agents server to Amazon Bedrock, Google Cloud's Agent Platform, a Foundry resource, or a model gateway means replacing one default. A server with no choice configured uses `anthropic`. The alternatives are written `bedrock`, `vertex`, `foundry`, and `gateway`, in the order of those four destinations. The key that holds this choice is `inference.provider`, also available as the environment variable `CMA_INFERENCE__PROVIDER`.